For every item in an earnings preview to be traceable, the list of places it can come from has to be short. One skill in Anthropic's `anthropics/financial-services` repository limits that list to two MCP servers: Kensho Grounding (`search`) and S&P Global (`kfinance`). If a figure or claim did not come from a call to one of them, it may not appear in the report, and no exception is granted. This is the data source rule of `earnings-preview-single`, part of the partner-built S&P Global plugin.